A community college coordinator named Marcus typed "help me plan a job program" and wasn't sure what else to add. To get a program design toolkit from Claude, he should state the target population, the annual participant count, the program structure and the target outcomes, then list the components he wants. A prompt of that shape reads:

```
I'm designing a tech workforce program for adults ages 18-26,
serving 120 participants annually.
Structure: 6-hour virtual course, 4 one-on-one coaching sessions.
Targets: 80% completion, 60% job placement within 90 days.
Create a program design toolkit in Excel with: program description
with mission and goals, logic model (inputs → activities → outputs →
outcomes), SWOT analysis with recommendations, evaluation framework
with indicators and data collection methods, resource planning
(staffing, budget), and executive dashboard.
```

The first lines supply the facts of his program, and the list tells Claude which parts the workbook should contain.